**Q: Yes/No checkboxes on a flat PDF: what should the entry box surround?**

Only the small square. For non-fillable forms, FORMS.md in the pdf skill of the research-agent demo (anthropics/claude-agent-sdk-demos) uses this example:

```
Are you a US citizen? Yes □  No □
```

The small square boxes (□) are the actual checkboxes to target, and they may sit to the left or to the right of their labels. Claude is told to distinguish label text such as "Yes" and "No" from the squares themselves. The entry bounding box, meaning the rectangle that marks where data is entered, should cover the square alone and leave the text label out.